Screenwriters watch scenes appear live in a drafting tool, where Claude passes each scene as a long tool argument. The feature works against the Claude API, but the company's Amazon Bedrock deployment of Sonnet 4.5 answers the same request with a 400.

The likely cause is this field on the tool definition, which streams input fragments as they are generated instead of buffering each parameter:

```json
"eager_input_streaming": true
```

Amazon Bedrock is a supported platform for eager input streaming. Even so, older Bedrock deployments have returned 400 on the field: Opus 4.5 / 4.6, Sonnet 4.0 / 4.5 and Haiku 4.5. When one of them does, remove the field from requests to that deployment and keep it elsewhere.

Without it, the default applies. The API buffers and validates each tool-input parameter before emitting any `input_json_delta` for it, so a scene shows up only after the whole parameter is generated.